Two colleagues on a discovery team compare to-do lists. The biochemist has protein abundance data to interpret and an unfamiliar sequence whose shape and relatives he wants to know. The medicinal chemist has a set of compounds and wants to spot likely troublemakers before making more.

Anthropic's product guide puts both lists within the "Analyze" stage of Claude Science. On the protein side, Claude Science covers proteomics quantitation and interpretation, protein structure prediction, and homolog search, which finds related sequences.

On the chemistry side, the guide lists three cheminformatics tasks. ADMET prediction estimates absorption, distribution, metabolism, excretion and toxicity. Similarity search finds compounds that resemble a given one. Structural alert flagging marks chemical substructures associated with problems, which is what the chemist was hoping to catch.